**Q: Here's something that bugs me with dashboards: I ask about this month, the data stops partway through, and it looks like a collapse against last month. How does Anthropic's commerce-agents merchant agent get told to handle that?**

The `performance-insights` skill in anthropics/commerce-agents treats the latest date in a returned series as the latest date the data covers. A period that runs past that date is therefore partial. The skill gives the merchant agent two ways to proceed. It can compare the partial period with the matching part of the baseline, or it can say that the comparison is partial against complete, giving both end dates.